**Q: Our support bot takes ages to finish a ticket. A colleague said to run `cost-optimize` from the claude-api skill because it makes everything leaner. Is that the right command?**

For waiting time, run `/claude-api latency-optimize` instead. It is the claude-api skill's workflow for cutting time per completed task, judged on the wait that your users actually feel. `cost-optimize` is its sibling, aimed at reducing spend. Whatever you type after the subcommand counts as your request, whether that is a path, a target, an idea to try or a question. The workflow calls a change a win only when your project's eval shows that quality held and a measurement on your workload shows that the wait fell.